**Runbook: issuing a fresh credential under the same `secret_name` in a Managed Agents vault**

Use this procedure in Claude Managed Agents (beta) when one credential in an end user's vault should be retired and a new credential should take over its key. A vault is the set of credentials tied to one end user, and a credential's key is its `secret_name` or its `mcp_server_url`. The steps are the same for both kinds of key. If only the secret value has changed, update the existing credential instead, because secret values can be rotated in place.

**Step 1: choose the narrow endpoint.** Two archive endpoints exist, and both purge stored secrets. `POST /v1/vaults/{id}/archive` takes the entire vault out of service, which is too broad for this job. The single-credential endpoint is the right one.

**Step 2: archive the old credential.**

```
POST /v1/vaults/{id}/credentials/{cred_id}/archive
```

This call releases the key so that a replacement credential can use it.

**Step 3: create the replacement.** Add a new credential to the same vault with the same `secret_name`.

**Step 4: verify with two list calls.** List the vault's credentials with default settings. The replacement appears and the old credential does not, since archived records are excluded by default. Repeat the call with `include_archived=true`, and both appear.

**What to expect on the old record.** Its `secret_name` is still visible after archiving. That is normal and does not mean the archive failed: the key remains on display while the secret payload has been purged.